Some Amazon Bedrock settings that a bootstrap server sends to Claude Desktop on 3P (third-party inference) wait for the user's approval before taking effect. The wait is skipped when the server's address was set by machine-scoped device management, and `trustBootstrapDelivery` can override the default. Values from the Enterprise Admin Console, the local configuration file or an MDM profile apply without approval. Keys that behave this way are labeled Consent required, among them `inferenceBedrockSsoStartUrl`, `inferenceBedrockSsoRegion`, `inferenceBedrockSsoAccountId` and `inferenceBedrockBaseUrl`.